**Q: When do the Platform Zero Data Retention terms come into play for Claude Opus 5.6? Trying to work out whether legal has anything to review.**

It depends on the use. To run Claude Opus 5.6 under Legacy ZDR (legacy zero data retention) in a promptable offering, you must accept the Platform Zero Data Retention terms first, unless terms you already signed cover the model.

For your own internal use and for non-promptable offerings, cloud provider users and organizations with an Anthropic account team have no additional terms to sign with Anthropic once the Anthropic account team confirms eligibility. That confirmation has to come first. If you run a platform offering Claude to your own customers, the platform rules take precedence: terms are required unless earlier ones cover the model or your account team confirms you have only non-promptable offerings.